Anthropic's `k12-check-for-understanding` skill requires asset-based language everywhere: in both of its output files and in every chat message. It bans eight words: "weak," "fragile," "can't," "behind," "deficient," "low," "struggling" and "failing." The replacement it asks for is specificity, not euphemism. Its example swaps "fragile understanding of denominators" for "treats the denominator as a count of parts rather than the size of each part."